**Giving a recurring Claude job different instructions**

Imagine that a weekly digest Claude posts in Slack should now cover open questions instead of decisions. The way to get the new behavior is stop and replace: have Claude stop the current job, then go to the channel that should receive the results and set up a fresh job there with the revised instructions. Claude Tag calls these recurring jobs routines, and stopping one and creating its replacement is the procedure for changing what a routine does.